Suppose the first call for a very large local transcript, sent with no `page` parameter, gets a busy-server 429 from the Compliance API. The retry also omits `page`; had the call carried a `page` value, the retry would repeat it exactly. Timing comes from `retry-after`, on the first failure and on each repeat. A response missing that header calls for exponential backoff from 1 second, doubling to at most 60. Failures that persist across runs go to your Anthropic representative along with the `request-id` header. This procedure applies when `error.details.error_code` is `transcript_read_server_busy`.